Gate headers in Claude for Legal skills should be written so that the gate is default-on, according to the repository's contributing guide. Where a gate has an exemption, the heading is phrased as the gate and the exemption is narrowed in a sub-bullet beneath it, never the other way around. The guide explains the choice this way: "A load-bearing parenthetical is a bug waiting to be reintroduced by the next edit."